Every request from Claude to a catering company's menu-costing server is failing. An audit finds no stranger's credentials, but the company's own certificate authority (CA) has been revoked. A token was also pasted into a public chat that morning.

The check of an MCP tunnel in Claude Enterprise handles this as its second case, which applies when no certificate or token is unknown. With your CA revoked, calls fail until the CA is replaced.

The leak sets the order. If a connect token leaked, the Owner first has new connect tokens deployed. After that, the Owner asks the engineer who runs the tunnel stack to follow the "If the CA was revoked" procedure. With no leaked connect token, the engineer goes straight to that procedure. Had the check found an unknown certificate or token, the company would respond to a compromised tunnel instead.